**Which repository's settings and MCP file win**

Order matters when a Claude Code self-hosted session (public beta, Team and Enterprise plans) has several repositories and isn't a project thread. The repository listed first can become the starting directory, making it the only one whose `.mcp.json` loads and whose `.claude/settings.json` serves as project settings. Those two files in the second and later repositories don't play that role. This arrangement occurs on a runner that uses the built-in checkout, not a `checkout` hook, and keeps the default `--capacity 1`.